**Favorites in the Linear GraphQL API**

`favorites(first)` lists the items a Linear user has starred, such as issues and projects. Two mutations go with it in the reference of the `linear-api` skill from Anthropic's claude-tag-plugins repository. `favoriteCreate` stars an item, and its input names the item by one of `issueId`, `projectId`, `cycleId`, `labelId` or `documentId`. `favoriteDelete` takes an `id` and removes the star.

```graphql
favorites(first)
favoriteCreate(input: {issueId | projectId | cycleId | labelId | documentId})
favoriteDelete(id)
```